# Self-test: four local session failures in a Compliance API export

Each item is a 503 of type `overloaded_error` from a Compliance API local session endpoint. Local sessions run on users' machines, and `page` is the pagination cursor. Decide what the client should do, then check the answer.

**1. A list request fails with "The local-sessions index is temporarily unavailable. Try again shortly." Move to the next page?**
No. The request returned no data, so the cursor stays where it is. Load or a backend condition has briefly taken listings offline; back off exponentially and resend.

**2. The message begins "The tags of one or more sessions can't be read right now", and the computed backoff is shorter than `retry-after`. Which wait applies?**
The header's. The API cannot read a session's tags, and retries use exponential backoff with `retry-after` as the minimum. The cursor does not advance.

**3. The list endpoint says it "cannot currently evaluate retention overrides for this page". Save the token and resume in two days?**
No. The token would be accepted, but after 24 hours it is re-evaluated against the current retention boundary and sessions can be skipped. Either start over later without `page`, or shrink the `created_at` window until the call succeeds and collect the omitted range on a later run.

**4. The same message ends in `for this session` on the retrieve or messages endpoint. Keep the walk open until it clears?**
No. A retention or data-handling setting has not been evaluated yet. That depends on the data and settings of the organization that ran the session, is unrelated to load, and can go on for an extended period. Skip the session ID, export the others, and retry it on a later run with a messages walk that omits `page`.